Nobody at a paint retailer can open the new workspace for its color-matching assistant. That morning an administrator saved an organization rule demanding a company encryption key, planning to create the key later in the week.

The steps ran backwards. In Enterprise Frontier Safeguards (EFS), a beta on Claude Platform, the **Policy for new workspaces** can require a customer-managed key or customer-owned storage. When the required key isn't registered, or the required bucket isn't added, no one can create a workspace that keeps Sealed Safety Data: the prompts, responses, and model reasoning that Anthropic encrypts in its own format.

The administrator creates the key in the company's key management service, then registers it under **Encryption keys** on the Claude Console's Data retention page with **Organization** selected. A bucket follows the same order: add it, see **Test setup** pass, and only then require it in the policy.